Some apps give members no way to set tags, and some usage takes place in a project without that project being recorded. A report on chat and session tags still accounts for both kinds of spend. The beta Usage and Cost Analytics API on Claude Platform puts them in the rows that carry no tag value, meaning that `tags.claude_apps` is `null`. Other untagged usage, such as incognito chats, shares those rows.